Members of a marketing team's Slack channel keep pasting the same style reminder into each request to Claude, and they are tired of typing an @-mention every time. Claude Tag, which runs Claude in Slack, handles both through the **Configure** link in the footer of any Claude reply in a channel. The link opens a claude.ai page for that one channel. The style reminder goes in the **Channel instructions** field, and **How Claude participates** controls whether Claude replies there without an @-mention.

Channel members can change these unless an admin restricts editing; to edit the instructions, a person must also belong to the Claude organization. Channel managers can change them for their assigned channels. Replies in DMs have no Configure link. Sending `@Claude !configure` in the channel makes Claude reply with a link to the same page.